**A houseplant helper that fails on every photo**

Mateo's plant-care app passes links to users' leaf photos in Messages API requests. This morning each one fails with `organization_media_urls_disabled`, although he deployed nothing.

That error code means the request held an image or PDF with a `url` source while his organization's **Allow images and PDFs by URL** setting is off. An organization admin controls that setting on the **Capabilities** page of the Claude Console. Base64-encoded files still work, and so does a `file_id` returned by the Files API. In the Python SDK, with `leaf_data` holding the base64-encoded photo:

```python
client = anthropic.Anthropic()
message = client.messages.create(
    model="claude-opus-5-6",
    max_tokens=1024,
    messages=[
        {
            "role": "user",
            "content": [
                {
                    "type": "image",
                    "source": {
                        "type": "base64",
                        "media_type": "image/jpeg",
                        "data": leaf_data,
                    },
                },
                {"type": "text", "text": "What is wrong with this leaf?"},
            ],
        }
    ],
)
```

If Mateo prefers links, the admin can turn the setting back on, and the change can take up to an hour to apply.